**Litigation Legal: an overview**

Litigation Legal is a plugin listed in the Claude marketplace at claude.com/marketplace/plugins/litigation-legal. According to its listing, it has two jobs. The first is managing a litigation portfolio, which takes in matters, deadlines, holds, demands and outside counsel. The second is carrying out litigation work: it prepares claim charts for both patent and civil matters, chronologies, deposition prep, privilege logs and drafts of briefs. The plugin adapts to the way its user practices litigation, whether that person works in-house, at a firm, or solo.

Seven items appear under "What's included" in the listing:

- `brief-section-drafter`
- `chronology`
- `claim-chart`
- `cold-start-interview`
- `customize`
- `demand-draft`
- `docket-watcher`

The listing describes `docket-watcher` as a scheduled agent. It watches court dockets for the matters in the active portfolio and pulls new filings from them. It also computes candidate deadlines and cross-references against the history and deliverables of each matter. The word "candidate" is the listing's own term for the deadlines that the agent works out.

Because it tracks active matters and their dates, `docket-watcher` relates to the portfolio half of the plugin's description. Items such as `claim-chart`, `chronology` and `brief-section-drafter` correspond to the work product that the listing names: charts, timelines of events and brief drafting.